**Serving a proxy that reads `X-Api-Key` from PHP, beta endpoints included**

Getting the key into `X-Api-Key` from the Anthropic PHP SDK on Claude API version `2026-10-21` has one trap. Calls under `$client->beta` that need a beta header bring their own `extraHeaders`, which replace the client's, so don't put the key there. Rewrite the outgoing request and forward it to `$next`:

```php
$sendXApiKey = fn (RequestInterface $request, callable $next): ResponseInterface => $next(
    $request->withoutHeader('Authorization')->withHeader('X-Api-Key', $apiKey)
);
```

Register the function on `Anthropic\Client` with `requestOptions: ['middleware' => [$sendXApiKey]]`.